**Replies that stream to a phone or browser**

Someone following a Claude Desktop session, a VS Code session or a `claude remote-control` session from a phone or browser now sees each reply arrive while it is being written. This is an improvement to Remote Control that shipped in Claude Code 2.1.326. Push notifications were touched in that version too: the masking of secrets got better for cloud sessions and for Remote Control.